**Organization tag shown in Claude's add-key dialog box**

**Organization tag** appears in the dialog box where you enter Azure Key Vault details for a customer-managed encryption key (CMEK), on both Claude Platform and Claude Enterprise. It shows the tag your key has to carry, in this form:

```text
anthropic-org-<ORGANIZATION_UUID>=true
```

`<ORGANIZATION_UUID>` is your Anthropic organization ID in lowercase, without the `org_` prefix. Compare the key's tags with the displayed value before you click **Add**, because a key lacking the tag fails verification.